A sales-email product serves its clients from four Anthropic organizations, all linked in the Verification Portal. The operations manager has scheduled four sign-offs, one per organization, so that the company can offer clients zero data retention (ZDR) on their Claude requests.

Linked organizations don't need a sign-off each. An admin accepts the Platform Zero Data Retention terms once, in an organization on the Claude API. That single acceptance covers every linked organization set to **Customer use**.

One exclusion limits this: HIPAA-ready organizations aren't covered, even when they are linked and set to **Customer use**. The manager's useful task is therefore to confirm how each organization is set, pick one that is on the Claude API, and have an admin who can accept the terms do so there. If any organization is on a cloud platform, the company contacts its Anthropic account team before accepting.